**A tampered conversation that passes untouched**

If history is altered on purpose and the Claude API response shows no thinking block removed, the result is bad news about the test setup. Preserved thinking, on models such as Claude Mythos 5.1, compares each block's signature with the conversation as sent; silence after a known edit shows this comparison did not happen for the request. Counting broken conversations in that state yields figures with no meaning, so measurement should halt. The Python probe `drop_block_probe.py` signals the situation in its self-test with the message `NOT WIRED` and exit status 1.